**Before I rank ways to cut our Claude API costs, do I need to run a batch of paid test requests to get real numbers? My guesses from reading the code feel shaky.**

Check your own logs first. If the application already records `response.usage` for each request, pull one representative day of those records. They give you the prompt-cache hit rate, the split between input and output tokens, and thinking-token spend as measurements, and reading them costs nothing in API charges. Rank your cost levers (caching, batching, effort, model choice and so on) on that data instead of on estimates from the request-building code. The logs also change how you report results: with app-side `usage` logs, each lever's savings ceiling can be quoted as a percentage of the current bill, whereas a code read supports only relative buckets.